**Q: I'd like to do my own cost and timing analysis on the Claude Cookbooks latency data. What outcome and token numbers does each attempt record?**

Each line of `sweep.jsonl` and `baseline.jsonl` in the Claude Cookbooks latency optimization results is one task attempt, and it carries `correct` and `secs` along with two sets of measurements.

For cost, there are the four token counts priced in `PRICE`: `input_tokens`, `cache_write`, `cache_read` and `output_tokens`.

For per-call detail, four fields hold one entry per model call: `call_secs`, `call_first_token_secs`, `call_output_tokens` and `call_thinking_tokens`. The last of these, `call_thinking_tokens`, is the part of each call's output tokens that was thinking, so it is included in the call's output tokens and should not be added on top of them.